**I started my `deploy` tool when its event came in, then got an idle event listing the same ID. Am I supposed to run it again?**

No. With async tools enabled in Claude Managed Agents (beta, header `managed-agents-2026-04-01`), the agent can work while calls are open, but when nothing else is running the session goes idle with `requires_action`. That event's `event_ids` can name a call you're already executing:

```text
agent.custom_tool_use      E1, deploy
session.status_idle        requires_action, event_ids: [E1]
```

Here `E1` is the ID of the call's event. Because you started `E1` on the first line, the `session.status_idle` event asks nothing new of you, and you can ignore it. Every call must run exactly once, so keep track of the IDs you have started and check against them.